**Q: I could have sworn early MCP auth docs talked about client credentials. Did I imagine that? And why was a proposal needed if so?**

You remembered correctly. As SEP-1046 (a Model Context Protocol proposal created on 2025-07-23) recounts it, the original MCP authorization specification did mention the OAuth client credentials flow, but later revisions removed it. That removal left a gap: at the time SEP-1046 was written, the specification said nothing about how to authorize machine-to-machine scenarios, where an end user cannot take part in interactive authorization. Closing that gap was the motivation for the proposal. The silence it describes reflects the specification as of mid-2025, so look to the current MCP specification and changelog for what applies now.